**Security review question: could a Managed Agents script approve its own `always_ask` call? We run a self-hosted worker in the cloud.**

Yes, given the right credential. In a Claude Managed Agents session with async tools, a script that holds a Developer API key or a Claude API access token can confirm its own call, with no decision from you. Don't give the agent either one.

Your setup has a second route to close. A self-hosted worker's AWS or Google Cloud credentials let a script do the same thing. Run tool calls somewhere they can't reach those credentials, and where they can't reach the cloud metadata server either. Your review should cover all of it: the API key, the access token, the worker's cloud credentials and the metadata server.